`CMA_explore_unfamiliar_codebase.ipynb` is the Claude Managed Agents tutorial in anthropics/claude-cookbooks about grounding an agent in a codebase it does not know. The codebase contains a planted stale-doc trap. A sidebar in the notebook shows how to add resources to a session that is already running, using `sessions.resources.add`. In Claude Managed Agents, a session is the run of an agent that persists files, tool state and conversation across turns.